**Design note for repository admins: stale approvals under Claude Approvals**

*Context.* Claude Approvals adds a check named **Claude Approvals** to the pull requests that it evaluates. Following the repository's policy file, the check reports who still has to approve. Where a branch requires the check, GitHub can hold the merge until it passes.

*Behavior on a push.* Evaluation happens after events such as a push or an approval, and each evaluation can change the check's title, the status text beside its name. When a push changes the diff, approvals given earlier can stop counting.

*The problem.* Claude can post an approving review of its own where the policy allows it. Sometimes GitHub doesn't let Approvals dismiss that review. The check's title then reads **Claude's approval still stands; dismiss it**, and a person has to step in. Either the contributor dismisses Claude's review, or they ask someone who may dismiss reviews on that branch.

*The option.* A repository admin can turn on the GitHub setting **Dismiss stale pull request approvals when new commits are pushed**. With it on, contributors see that title less often.

*The cost.* The setting is not limited to Claude's review. GitHub dismisses everyone's earlier approvals on most pushes, so human reviewers may have to approve again.

*The choice.* Leaving the setting off means that someone dismisses Claude's review by hand whenever the title appears. Turning it on reduces that work and can add repeat approvals for reviewers. The setting makes the title less frequent and carries no promise that it disappears.